**I just turned on Chrome support in Claude Code for the very first time. The extension is installed, Chrome has been open all day, and nothing is detected. Did I break something?**

Probably not; try restarting Chrome. The first time you enable Chrome integration, Claude Code installs a native messaging host configuration file, named `com.anthropic.claude_code_browser_extension.json` on macOS and Linux. Chrome reads that configuration when it starts up, so a browser that was already running needs a restart to pick it up. Quit Chrome and open it again whenever the Claude in Chrome extension isn't detected on your first attempt. If it still isn't found, run `/chrome` in Claude Code and select "Reconnect extension".